**Q: My understanding is that getting into the Claude directory is just an upload: I send in my plugin and it's listed right away. Correct?**

No, listing depends on approval. The sequence has three steps: you build the plugin, you submit it through the directory submission portal, and it is listed in the Claude directory once approved. A plugin here means a package of MCP connectors, Agent Skills, or both.

There is also a condition on who can submit. When Anthropic announced the directory submission portal on September 25, 2026, it said the portal is open to developers on paid Claude plans.